HaemoLink is a mobile app made to address a medical supply crisis: doctors being unable to find blood. Sumeet Doshi built it completely solo, with Claude as his build partner. The description of his Code with Claude session called HaemoLink "a real mobile app currently in active pilot with doctors," so at the time of that description the app had been shipped and doctors were piloting it.